Search terms that cost money without producing conversions can be identified from Claude and added as negative keywords, with the addition waiting on the user's approval. The platforms covered for this task are Google Ads and Microsoft Ads (Bing Ads). Windsor.ai's plugin, Windsor.ai for Search Ads, provides it as the `/search-terms` slash command.